**Adapting `run_deploy` for your application**

`run_deploy` in the Python async tools tutorial client for Claude Managed Agents (beta) is only a stand-in that sleeps and returns a fixed string:

```python
def run_deploy(tool_input: dict[str, object]) -> str:
    time.sleep(2)
    if "branch" not in tool_input:
        raise ValueError("branch is required")
    return "Deployed to staging."
```

The client runs it in the background while messaging the agent. To use the client in your own application, replace this function with your own code. You also need to handle failures, for example an event stream that ends early.